Port `8080` is where a Claude Code self-hosted runner serves its `/healthz` and `/metrics` endpoints unless told otherwise. To move both endpoints to another port, or to switch the listener off by choosing port `0`, set `SELF_HOSTED_RUNNER_HEALTH_PORT` or pass `--health-port`. A runner is the process that runs Claude Code cloud sessions on an organization's own hosts, part of the self-hosted environments public beta for Team and Enterprise plans.

```bash
# Turn the listener off
export SELF_HOSTED_RUNNER_HEALTH_PORT=0
```